A new company signs up for a platform's product and will share the platform's bucket. The platform begins by finding the company on Anthropic's eligibility list. Next comes a user profile, created and marked as eligible, followed by a check that it is active, and finally a test request. That sequence is the standard onboarding for Enterprise Frontier Safeguards (EFS, in beta) on Claude Models on Google Cloud (Google managed). It changes under the special cases, such as a customer who already has a profile or needs their own bucket.